A newly created sign-in app has three scopes switched on, `openid`, `email` and `profile`, and none of them brings a refresh token. In signing in with Claude (beta), a refresh token that stands for the other requested scopes needs one more step first: enabling **Offline access** on the app's **Permissions** tab. The app then requests the `offline_access` scope.